**Q: We cache Claude file IDs and reuse them across conversations. I figured the Messages API would just skip an attachment whose lifetime had ended and answer the text part. True?**

It won't skip it. A message that references an expired Files API file fails. In Anthropic's C# SDK, that applies to a `client.Messages.Create` request whose `DocumentBlockParam` has a `FileDocumentSource` with the expired file's ID in `FileID`.

For a cache like yours, store `ExpiresAt` from the upload's `FileMetadata` next to `ID`, and check it before reusing the ID. With `client.Files` and no beta header (SDK 12.41.0 or later), `ExpiresAt` is `null` when the file has no expiry. An expiry set through `ExpiresInSeconds` can't be changed later, so once the time has passed, upload the document again and reference the new ID.